Reviewing social media posts before they go out takes an explicit request: the user asks Claude to save them as drafts. Drafts stay unpublished until the user gives approval inside Buffer. Without that request, anything scheduled goes out automatically. This rule belongs to the Buffer plugin from the Claude Marketplace, through which Claude can publish a post immediately, assign it a specific time, or place it in the user's Buffer queue.